A support team lead has poured every policy, template and rare exception into one long instruction file for Claude, and she asks whether more is always better. Her file is a SKILL.md, the file that defines a skill, meaning custom instructions that extend Claude for a specific task. Anthropic's guide "How to create Skills" advises authors to avoid bloating the context window with unnecessary content. The test it offers is a question to ask of each piece of information: does this need to be loaded every time, or only conditionally? She can go through her file item by item. What every request depends on stays in SKILL.md. What matters only for certain requests can move to separate files, which Claude reads when the user's task calls for them.